**Which Compliance API event tracks the model router being switched on or off?**

Use `org_model_router_updated`, returned by `GET /v1/compliance/activities`. It is logged when an administrator enables or disables the model router for unified Chat and Cowork, at the level of an organization or a role. The boolean `enabled` says whether the router is now on for that organization or role. One exception affects how you read it: `enabled` is false when the router is selected for the built-in Admin role or the built-in Owner and Primary Owner roles. Those selections show up in the optional fields `enabled_for_admins` and `enabled_for_owners`.